Priya has just taken over as chief technology officer at an asset manager, and the board wants to know which department should be first in line for Claude training budget. The front office is loud about its plans, but she suspects her own staff will carry most of the load. Anthropic's guide "The AI investment firm" supports that guess. It says engineering and data teams work with Claude more than any other team at an investment firm. The guide describes their position in the firm: they build the systems that the other teams' agents depend on. Their use of Claude takes two forms in the guide. They write code with it, and they rebuild the firm's systems and data so that agents can work with those systems too.